The quickstart stack for self-hosted Claude Managed Agents is reached at `http://127.0.0.1:8400`, and its server API key is stored as `CMA_SERVER__API_KEY` in a `.env` file. From the directory that holds that file, run:

```bash
export ANTHROPIC_BASE_URL=http://127.0.0.1:8400
export ANTHROPIC_API_KEY=$(grep '^CMA_SERVER__API_KEY=' .env | cut -d= -f2)
```

The SDK and the `ant` CLI then call that server. A Kubernetes deployment uses these same two variables, and its port-forward has to keep running.